**Q: Someone emailed us an Anthropic issuer URL, saying it's for their company's Claude Managed Agents. Can I just add it to our authorization server?**

Not unless you can confirm who sent it. With workload authorization grants (beta, available by request), the customer issuer is the Anthropic URL that identifies the organization running the agents, and your server matches each grant's `iss` against the issuers you've stored. Trust it in three steps, once per customer:

1. Get the URL from the customer through a channel where you can confirm their identity.
2. Check that it starts with `https://identity.anthropic.com/issuers/`.
3. Store the full URL with that customer's account or accounts.

A complete issuer looks like `https://identity.anthropic.com/issuers/iss_abcdefghijklmnopqrstuv`. Keep the whole string, not only the prefix.